**Q: I just created a telemetry destination for our Anthropic organization from a Go program. Is there any built-in way to try it out?**

Yes. The Anthropic Go SDK (anthropic-sdk-go) has a beta method for this, `client.Beta.Organization.TelemetryDestinations.Test`. Pass it a `context.Context`, the ID of the destination as a string, and an `anthropic.BetaOrganizationTelemetryDestinationTestParams` value:

```go
var body anthropic.BetaOrganizationTelemetryDestinationTestParams
result, err := client.Beta.Organization.TelemetryDestinations.Test(ctx, destinationID, body)
```

The call sends POST /v1/organizations/telemetry_destinations/{destination_id}/test, with `destinationID` filling the path parameter. It returns `*anthropic.BetaTelemetryDestinationTestResponse` and an `error`. That response is a dedicated type, so it is not the `*anthropic.BetaTelemetryDestination` that you received when you created the destination with `New`.